**Audit logs in Claude Enterprise**

Audit logs in Claude Enterprise are metadata-only. They record events, meaning who did what and when, for both admin and member actions. They contain no prompts and no completions, so they are the wrong answer when someone asks for conversation content. The Compliance API also includes audit log events, which means that one record carries both content and metadata, but the distinction between the two kinds of data still matters.